**Q: Where does a Claude Code plugin command get its name, and how can I tell in the help list that it came from a plugin?**

The name comes from the Markdown file that defines the command. A file called `foo.md` in the plugin's `commands/` directory becomes `/foo`. In `/help`, Claude Code marks plugin commands with a label of the form "(plugin:plugin-name)", which identifies the plugin that supplies them. The plugin-features reference in the plugin-dev plugin's command-development skill shows the mapping like this:

```
plugin-name/
├── commands/
│   ├── foo.md            # /foo (plugin:plugin-name)
│   └── bar.md            # /bar (plugin:plugin-name)
└── plugin.json
```

So `plugin-name/commands/foo.md` is listed as `/foo (plugin:plugin-name)`, and `bar.md` in the same directory is listed as `/bar (plugin:plugin-name)`.